**If I use the Bulk Edit Listings for Etsy plugin to switch my listings to a different shipping setup, I assume I won't know what customers get charged until it's done?**

You'll know beforehand. The change-shipping-profile skill in the Bulk Edit Listings for Etsy plugin, available in the Claude marketplace, shows the rates buyers will pay first, ahead of moving several Etsy listings to another delivery profile. It is intended for sellers who want to change shipping, switch the shipping profile or fix postage on many listings.